**Q: I've got a half-finished project sitting on my desktop. If I ask Claude to clean everything up, how do I keep it from moving that folder?**

Tell Claude at the start. When you begin a file-organizing task in Claude Desktop and grant access to your desktop or a folder, name anything Claude shouldn't touch. A folder for work in progress is the typical case. You could add a line to your request like this:

```
Leave the folder for my current project exactly where it is.
```

Use the folder's real name so there is no ambiguity. Stating exclusions belongs with the initial setup, alongside starting the task and granting access.